### Separating agent authors from agent runners

*With Claude Managed Agents on Claude Platform on AWS, can one team define agents while a service only starts sessions?*

Yes, IAM treats the two as separate permissions. Defining an agent with `POST /v1/agents` needs `CreateAgent`, and starting a session with `POST /v1/sessions` needs `CreateSession`. Changes afterward have their own actions:

```text
Authors: CreateAgent    POST /v1/agents
         UpdateAgent    POST /v1/agents/{id}
         GetAgent       GET  /v1/agents/{id}/versions
Service: CreateSession  POST /v1/sessions
         UpdateSession  POST /v1/sessions/{id}
```

All of them take the `aws-external-anthropic` prefix in a policy. `UpdateSession` also authorizes `POST /v1/sessions/{id}/events`, so a service that posts events to its sessions needs it alongside `CreateSession`.